**I use Claude Code in screen reader mode. I typed `/tui fullscreen` and only got a message back. Is something broken, and did it alter my settings?**

Nothing is broken, and your saved `tui` setting is the same as before. Screen reader mode always uses Claude Code's classic renderer, so when you ask for fullscreen rendering (the research preview renderer that draws on the terminal's alternate screen buffer), Claude Code explains why it isn't switching and stays where it is. There is one exception: attached background sessions still render fullscreen, even with screen reader mode on. In every other session under screen reader mode, `/tui fullscreen` produces the explanation you saw.